**Undoing a later change without restoring a revoked token**

Say you want to undo a change to a Claude Enterprise MCP tunnel install on Helm, some time after replacing its connect token (the credential the tunnel client reads at startup). Check which Secret the target revision names before going back to it. If the Owner has already revoked the previous token, a revision from before the switch would point the pods at a token that has been revoked. The revisions to rule out are those whose `tunnel.connectTokenSecret` value names an old Secret.